**Turning a project title into an accepted plugin identifier**

A title like `Sales_Report Tool v2.0` breaks several rules at once when uploaded as a plugin identifier to the Plugins API (Claude Enterprise): it has capitals, an underscore, spaces, and a dot. Rewritten as `sales-report-tool-v2`, it uses only lowercase letters, hyphens, and a digit, and it stays within 64 characters. Lowercase letters from other alphabets, such as Cyrillic or Greek, would be acceptable too. The value goes in the `name` field of the manifest at `.claude-plugin/plugin.json`.